A key's presence on a Claude Platform user profile doesn't show that an Anthropic program applies, because every profile lists every program key. The value under the key carries the answer. To check an end customer, a platform retrieves their user profile and looks up the program by key, for instance `efs` for Enterprise Frontier Safeguards or `cyber`. These keys sit in the field called `programs`. Developers working in Go or C# write `Efs`, `Cyber` and `Programs` instead.